**When Inference hooks can't report group membership**

Sometimes Anthropic has no group information to send to a Claude Enterprise organization's AI security server, the HTTPS endpoint that judges Inference hooks requests. A connection test carries a null `actor.id`, many Claude Tag requests do as well, and a group lookup can fail. Reading such a request as "member of nothing" is a mistake, because membership is unknown. Decide in advance which policy the server applies by default. The signal for this state is an `actor.groups` field that is `null` or left out, and it must be handled separately from `[]`.